Lucía is editing a data script from a train, and Claude Code ends a request with `Request timed out`. Her habit is to toggle her Wi-Fi every time this happens, without knowing whether her connection is even involved.

The rest of the message tells her where to look. In the Claude Code error reference, `Request timed out` is treated as a server error by default, and the recovery guidance is under Server errors. If the message mentions her internet connection, it counts as a network error instead, and the Network part of the reference applies.

So Lucía reads the full text before acting. With no reference to her internet connection, she follows the server error steps. When the connection is named, she switches to the network steps.